**Q: If I update a model in Excel with Claude, do I have to set everything up again when I move on to the slides or the client email?**

A: You don't have to rebuild it. With Claude for Microsoft 365, context carries across the suite, according to Anthropic's guide "Claude for the financial industry". An analyst can update a financial model built in Excel, have Claude explain it with cell-level citations, and then turn that model into a slide or a client email without rebuilding anything. The guide illustrates this with a sample request: "Update this DCF with the new guidance and turn it into a three-slide deck."